Locally stored credentials are what the `ant` command-line tool can use to call the Claude API. One way to obtain them is a browser sign-in: an OAuth flow runs against the Claude Console, and the CLI keeps what the flow returns on the machine for later API calls. The command that opens this flow is `ant auth login`.

```bash
ant auth login
```